An open question can sit unanswered while a Claude API codebase is read, documentation pages are fetched and a profile of the wait is built. None of those steps pauses for a reply; each goes ahead on an assumption that is stated to the user. A paid run is the one thing that cannot start on such an assumption, since the default for any spend is "nothing billed". The workflow that divides its work this way is `/claude-api latency-optimize`.